**Q: I'm about to set up the YouTrack plugin for Claude, and I'm assuming nothing is needed on the YouTrack side. Is that right?**

No, there is a requirement on the YouTrack side. The YouTrack plugin for Claude requires automatic OAuth client registration in YouTrack. The plugin's listing in the Claude marketplace states it in these words: "Requires automatic OAuth client registration in YouTrack." Check that this condition is met in your YouTrack before you count on Claude to search issues, log time or update knowledge base articles through the plugin.